A parallelization workflow can be illustrated with a material designer application built on Claude, where users upload an image of a part and get a recommendation for the best material. The app does not use one prompt asking Claude to choose between metal, polymer, ceramic, composite, elastomer, or wood. It sends the same image in parallel requests, each evaluating the part for one material type. Each prompt includes criteria relevant to its material, such as strength requirements, temperature resistance, or manufacturing constraints.